# Questions from a Windows user returning to Claude Science

**Where did the Claude Science desktop app go?**
The standalone app has closed. Claude Science has moved into Claude, where you turn it on. If you worked in the old app, visit https://claude.ai/move-claude-science to add that work to Claude.

**Can I use R if Claude runs code directly on Windows?**
Yes, with one condition: Claude runs R scripts using the R that you have installed. Claude Science's built-in R doesn't work yet when code runs directly on Windows.

**What about conda packages?**
Those don't work yet in that mode either.

**Is there a security warning for running directly on Windows?**
There is. Malicious code could reach other websites.

**My organization hosts its own Python packages. Will Claude use that mirror?**
Code run directly on Windows can use a Python package mirror when two conditions hold. The Claude desktop app must be version 19.39161 or later, and the mirror must need no login.

**Does a large file reload at every step of an analysis?**
No. While Claude is working, your data stays loaded from one step to the next. You can build on an earlier result or try a different idea without waiting for big files to load again.

**I left a chat alone for a while and the data had to load again. Why?**
Data held in memory may be cleared when a chat is idle, and Claude can load it again. When code runs on your own computer, data stays loaded longer.